**Overriding a repository's shared cross-session settings in Claude Code**

A value that a repository shares for certain cross-session settings stopped being final on January 6, 2027, when Claude Code 2.1.361 was released. Three things can displace it: managed settings override it, `--settings` overrides it, and `.claude/settings.local.json` can set it aside. The two settings covered by this change are `isolatePeerMachines` and `crossSessionInbound`.